**My Bedrock agent doesn't need the internet, so I disabled web search in the toolset config. Now I get a 400. Isn't turning a tool off always allowed?**

Not for web search or web fetch. In the Claude Managed Agents beta on Amazon Bedrock, the agent toolset (the agent's built-in tools) includes neither of them. Any entry in the toolset's `configs` that names one returns a 400 error, even an entry whose only purpose is to disable the tool. In the C# and Go SDKs the field is `Configs`.

Delete those entries from your request. You lose nothing by doing so, since both tools are already unavailable on Amazon Bedrock.